**A readable eval that cannot steer prompt iterations**

Twenty cases are easy to skim in a sitting, yet they may be too few to tell whether a rewritten system prompt made a Claude app slightly better. A team that plans round after round of such rewrites, each scored on the same eval, should therefore ask how large a gain it hopes to detect and size the input set to match, instead of counting only what a reviewer can read. This iterative use of an eval is known as hill-climbing.